**Q: I only care about connector usage inside Claude Code. What values does the product filter take?**

On the Claude API's Get Connector Usage endpoint, `GET /v1/organizations/analytics/connectors`, the `product` dimension of `filter[]` takes one of five values: `chat_cowork_unified`, `chat`, `claude_code`, `cowork` or `office_agent`. For Claude Code, send this:

```
GET /v1/organizations/analytics/connectors?date=2026-06-01&filter[]=product:claude_code
```

One value has a condition: `chat_cowork_unified` is accepted only where Chat and Cowork unified is available. To include more than one product, repeat the parameter, since several entries within the same dimension are combined with OR. Your organization has to be on a Claude Enterprise plan, and the API key needs the `read:analytics` scope.